Five situations can look like reasons to wave a data processing activity through without privacy triage, the check on whether a Privacy Impact Assessment is needed. The data is described as anonymized, the company already does something similar, the project is only a pilot, a vendor supposedly handles all the privacy, or the activity merely produces inferred data and derived attributes. None of the five bypasses triage or automatically results in a PROCEED classification, according to the edge cases written into `use-case-triage`, a skill of the privacy-legal plugin in Anthropic's claude-for-legal repository on GitHub.